# Decision guide: test or validate a Claude Code plugin?

Two `claude plugin` shell subcommands, `test` and `validate`, answer different questions about a plugin. Pick by what you need to know.

**Does my mod's code pass its tests?** Use `claude plugin test [directory]`. A mod is a plugin whose code registers event handlers, and this command is its test runner. Files are selected by suffix: anything under the directory ending in `.test.ts` or `.test.tsx` runs. Status 1 signals a failed test. No session, sign-in, or network is involved, and omitting the directory means the current one.

```bash
claude plugin test ./first-mod
```

**Are my manifests and component files valid?** Use `claude plugin validate <path> [options]`. It handles a plugin manifest, a marketplace manifest, or the skills, agents, and commands in a directory. Pass either a manifest file or a directory as the path. A CI job can act on the exit code.

**Does a script need to read the findings?** Add `--json`, available in Claude Code v2.1.259 or later. The report arrives as a single JSON object, and the exit codes don't change.

**Am I submitting the plugin to Anthropic's directory?** Add `--profile directory`, available in Claude Code v2.1.305 or later. The run then fails if the directory checks find a problem that would get the submission refused. These checks are a subset of the ones the directory runs on a submitted plugin.

| Need | Command | Version condition |
| :- | :- | :- |
| Machine-readable report | `claude plugin validate ./my-plugin --json` | v2.1.259 or later |
| Fail on submission blockers | `claude plugin validate ./my-plugin --profile directory` | v2.1.305 or later |